**A colleague sent me her checklist for turning on Cyber Verification Program access levels. Her company doesn't have EFS and mine does. Can I reuse it?**

Check before you do. With Enterprise Frontier Safeguards (EFS), some platforms need different steps, so a checklist written without EFS may not match your setup. Read Anthropic's guide "Use the Cyber Verification Program with Enterprise Frontier Safeguards" before you turn anything on.

For context, the general procedure is this: once your organization is approved, you turn on access levels for each linked AWS account or Google Cloud project under **Access on linked accounts**, on the program's page in the Verification Portal. A linked account is one you've proved to Anthropic that you administer. The EFS guide comes ahead of that procedure.